**Which flag un-redacts advisor output in Claude Managed Agents?**

No flag does it, since the `advisor` setting accepts only `type` and `model`. Readability is the policy of the advisor model, meaning the model that the primary thread consults mid-turn, and it mirrors the result variants of the Messages API advisor tool. In Managed Agents (beta), `claude-opus-5-6` returns redacted results, so your client receives only this placeholder:

```json
[{"type": "redacted"}]
```

To read advice as text on the event stream, choose an advisor that returns plaintext results, such as Claude Opus 4.8. Check the advisor tool's model compatibility table first, because some agent models pair only with redacted-result advisors, and an invalid pairing gets a 400 validation error. Advisor models aren't available on Amazon Bedrock.